**Q: I'm adding my own component to a commerce-agents shopping agent and would like tappable follow-up buttons under it. Can I add a chips field to its payload?**

No. In anthropics/commerce-agents, `present_suggestions` is the one tool that carries a turn's suggestion chips, and no other payload carries them, whether built-in or an extension. A turn gets up to four chips. The model calls `present_suggestions` in the same round as the turn's last component, or on its own when the turn has no component. When the user taps a chip, it is sent as the next user message. For merchant agents there is one more rule: under host approval, the merchant prompt says that no chip approves or applies.